A piano tuner gets an email asking when he can come by this week. He has double-booked himself before by offering a time from memory, and he does not want a drafted reply to repeat the mistake.

For scheduling emails, the inbox-manager skill in Anthropic's Small Business plugin tells Claude to propose real times from the live calendar. The sample in its reply-drafting reference offers two openings and asks the customer to choose:

```
Hi Dana,
Thursday morning or Friday after 1 both work on my end. Which is easier?
Thanks, Ray
```

If the tuner has no calendar connected, Claude is to ask for the other person's availability instead of inventing slots. The stated reason is that a slot that turns out to be taken costs a second exchange and an apology.